**Q: I'm new to Claude Managed Agents. How do I set up a place for one user's credentials in Python, and link it to that user's ID in my database?**

Create a vault. In Claude Managed Agents (beta), a vault is the collection of credentials associated with one end user. Give it a `display_name`, and use the optional `metadata` to map it back to your own user records. With the Python SDK:

```python
vault = client.beta.vaults.create(
    display_name="Alice",
    metadata={"external_user_id": "usr_abc123"},
)
print(vault.id)  # "vlt_01ABC..."
```

The call returns the full vault record:

```json
{
  "type": "vault",
  "id": "vlt_01ABC...",
  "display_name": "Alice",
  "metadata": { "external_user_id": "usr_abc123" },
  "created_at": "2026-03-18T10:00:00Z",
  "updated_at": "2026-03-18T10:00:00Z",
  "archived_at": null
}
```

Keep the `id`, since you use it to add credentials to the vault and to reference the vault at session creation.